A mock built by patching `httpx` can intercept only what travels through `httpx`. In 1.x, the `anthropic` Python SDK sends its requests through `httpx2`, a maintained fork, and such a mock no longer sees them. No message reports the change. Tests carried over from 0.x therefore need a deliberate review wherever they fake HTTP, and these names locate them:

```
respx
pytest_httpx
httpx_mock
vcr
MockTransport
```